The dashboard of a veterinary clinic's appointment assistant shows zero requests reaching the clinic's private tool server, although the developer finished the setup form in the Claude Console an hour ago. The form only created a record of an MCP tunnel, the Claude Platform feature (in research preview) that routes traffic to MCP servers inside a private network.

Traffic depends on two further conditions. First, the tunnel stack, the software deployed inside the clinic's network, has to be running and dialed in with the tunnel token. Second, the tunnel must hold at least one active CA certificate; without one it cannot accept connections at all. The developer should deploy the stack with Docker Compose or Helm and check that the **Certificates** section of the tunnel's detail page lists an active certificate.